A rate limit row on the Claude API is one set of limits for requests, input tokens, and output tokens per minute (RPM, ITPM, OTPM). Models in a row share them, including any limit increase or workspace rate limit. The shared rows are:

- Claude Fable 5.1 and Fable 5
- Claude Opus 5.6 and Opus 5.5
- Claude Sonnet 5.6 and Sonnet 5.5
- Claude Opus 4.x: Opus 4.8, 4.7, 4.6, and 4.5 (4.5 is deprecated on the Claude API)

Claude Fable 5.2, Opus 5, Sonnet 5, Sonnet 4.6, Haiku 5.5, and Haiku 4.5 each have a row alone.